SDK retries run before a developer's error handling in the Claude API SDKs. When the SDK retries a failed request, the error reaches application code only after those retries have failed. Not every failure is retried: once a stream has started, for example, the SDK doesn't retry the request when an error event arrives. In Python, an `except anthropic.RateLimitError` branch therefore runs after whatever retries applied to that request.